The rubric of a `user.define_outcome` event is the text that the Claude Managed Agents (beta) harness grades each iteration against, and it can be a Markdown list of checkable criteria. The starter below, written for a competitor-pricing report, covers the output file and its location, citations, a summary table, how current the prices are, and leftover placeholders. It is meant to be tuned. In TypeScript the string is passed as `rubric: { type: "text", content: STARTER_RUBRIC }`.

```typescript
const STARTER_RUBRIC = `# Report rubric - starter, tune the criteria
- Output is a single \`report.md\` in /mnt/session/outputs/
- Every claim cites a source URL
- Includes a summary table with one row per competitor
- Prices are current as of the run date and each row says where it was read from
- No placeholder text, TODOs, or empty sections remain
`;
```